**Q: Anthropic approved our platform for EFS, yet we have no access to the eligibility list. What's missing? And once we get it, who's allowed to look?**

Check whether you accepted the terms. Access to the Enterprise Frontier Safeguards (EFS) eligibility list takes both approval and acceptance of the EFS terms.

With access, download each version once and store its ID. The download requests match the ones for zero data retention (ZDR).

Viewing is restricted, because the list is confidential under your Agreement with Anthropic. Its only permitted use is checking eligibility, and inside your organization it goes only to the people who need to see it for that work.